**Uploading a draft Safety Case response and editing it later**

*Q: My plan: drop in a placeholder `no_violation` response on day one so we're covered, then overwrite it when the investigation wraps up. Any downside?*

A serious one: the placeholder can become your final answer. In Enterprise Frontier Safeguards (beta), Anthropic counts the first valid response file that it reads for a Safety Case, then closes the case. Nothing can change that response afterward, the case doesn't reopen, and files written after the close are ignored.

Overwriting the file in `review-responses/` works only while the Safety Case is open and Anthropic hasn't yet read a valid response. Since Anthropic checks that prefix on a schedule, a valid draft could be read before your edit. Finish the investigation, then write the determination within the 7 calendar days.